Age and materiality are the two measures by which Claude reports open regulatory gaps in the Regulatory Counsel plugin (`regulatory-legal`) from Anthropic's claude-for-legal repository. The plugin learns what "material" means to a given user during its first-run cold-start interview. A user gets the report of open gaps by leaving off both the `--close` and `--accept` arguments and running the tracker skill alone:

```
/gaps
```